**We sample only some of our traces. I figured the Claude API would still export a span for every request, since that happens server-side. True?**

Not for requests marked unsampled. The Claude API reads each request's trace context from the W3C `traceparent` header. When the sampled flag in that header is off, the API emits neither the request's span nor the spans under it, so your OpenTelemetry destination receives none of them.

The same header controls nesting. By default, Claude API spans sit in traces of their own. Sending your current trace context in `traceparent` connects them to your application's trace, where they appear under your spans.